**Our product changes a lot and our ticket categories shift with it. I've maintained ML classifiers for years and dread the relabeling. Is Claude any better here?**

Yes, evolving categories are a strong reason to pick Claude over traditional ML for ticket routing. As you have experienced, changing a traditional ML approach once it is established is laborious and data-intensive. Claude, used through the Claude API, can easily adapt when a class definition changes or a new class appears, without extensive relabeling of training data. If your product gains an integration and you want a new "Integration and API" category, or customer needs change what belongs under an existing category, the router can follow those changes without the large relabeling effort a traditional classifier would demand.